On a Monday maintenance shift, a systems engineer for a hotel group plans to bump the version of the software linking Claude to the housekeeping scheduler. The settings page carries a notice she hasn't looked at closely: "This is a beta tunnel".

For an MCP tunnel in Claude Enterprise, that banner in **Organization settings > Tunnels** means the tunnel runs Helm chart 2 (or earlier) or the research preview's Docker Compose file. It can't be upgraded in place, so it must be replaced with a new tunnel while the old one stays working. The banner decides this path, not the **Beta** badge.

Before starting, she goes through the research preview upgrade checks: the organization's access, any Tunnels API key used to install, the IP allowlist and any Beta token. She leaves the old install's chart unchanged.